**Listing Claude models with AWS credentials**

A developer holding an AWS access key pair, a session token, a region and a workspace ID can retrieve the available Claude models with a SigV4-signed GET request:

```bash
curl https://aws-external-anthropic.$AWS_REGION.api.aws/v1/models \
    -H 'anthropic-version: 2026-10-21' \
    --aws-sigv4 "aws:amz:$AWS_REGION:aws-external-anthropic" \
    --user "$AWS_ACCESS_KEY_ID:$AWS_SECRET_ACCESS_KEY" \
    -H "x-amz-security-token: $AWS_SESSION_TOKEN" \
    -H "anthropic-workspace-id: $ANTHROPIC_AWS_WORKSPACE_ID"
```

The session token travels in `x-amz-security-token` and the workspace in `anthropic-workspace-id`, while `$AWS_REGION` appears in both the hostname and the signing string. This is the form that List Models (`GET /v1/models`) takes on Claude Platform on AWS.